For a grant-writing service, each job comes with a clear finish line: a two-page draft that covers budget, timeline and impact. On hosted Claude Managed Agents, the developer registered that finish line on the session as a separate step. On the team's self-hosted server, the same step is rejected.

The step defines a session outcome, and session outcomes aren't available on a self-hosted Claude Managed Agents server. Defining one returns a `400` error.

Instead, describe the task in a `user.message` event, the event that carries the user's message into a session. The developer removes the outcome call and moves the requirements into the message text, for example:

```text
Write a two-page grant draft for the community garden project.
Cover the budget, the timeline, and the expected impact.
```